A developer at a fitness studio is building an attendance tool for Zoom classes. It should look different when an instructor opens it during a class than when she opens it from the main Zoom window, and during class it must record which meeting it is in.

The Zoom Apps SDK supplies both pieces. The response from its `config()` call has a `runningContext` field that says where the app is running, with values such as 'inMeeting', 'inMainClient', 'inWebinar' and 'inImmersive'. Calling `zoomSdk.getMeetingContext()` afterward returns an object whose `meetingID` field holds the meeting ID. The zoom-apps-sdk skill in the Zoom plugin of Anthropic's knowledge-work-plugins repository shows the sequence, with 'getMeetingContext' among the requested capabilities:

```javascript
const configResponse = await zoomSdk.config({
  capabilities: ['shareApp', 'getMeetingContext', 'getUserContext'],
  version: '0.16'
});

console.log('Running context:', configResponse.runningContext);

const context = await zoomSdk.getMeetingContext();
console.log('Meeting ID:', context.meetingID);
```